**Q: Since our team added a gateway, Claude Code fails with "Bedrock streaming response has content-type" followed by `text/event-stream`. Isn't that the normal header for a stream?**

Not for Amazon Bedrock. Its `InvokeModelWithResponseStream` responses use a binary event-stream format with `Content-Type: application/vnd.amazon.eventstream`. When a gateway changes that header to any other value, Claude Code rejects the response, and the error names the value it got. `text/event-stream` is the common rewrite, coming from an integration that re-emits the stream as server-sent events.

The error message also mentions the `CLAUDE_CODE_DISABLE_BEDROCK_CONTENT_TYPE_GUARD` variable. To fix the error, have the gateway forward Bedrock's response body and its `Content-Type` header without modification.